**Worked example: writing one Zoom I420 frame to disk**

The Windows raw video capture guide in the partner-built Zoom plugin (from Anthropic's knowledge-work-plugins repository) saves every frame it receives from the Zoom Meeting SDK. Frames arrive in `onRawDataFrameReceived(YUVRawDataI420* data)`, the callback of an `IZoomSDKRendererDelegate` subclass that fires for each new video frame. That callback hands the frame to a helper function:

```cpp
void ZoomSDKRendererDelegate::SaveToRawYUVFile(YUVRawDataI420* data) {
    std::ofstream outputFile("output.yuv", std::ios::out | std::ios::binary | std::ios::app);
    if (!outputFile.is_open()) {
        std::cerr << "[VIDEO] Error opening output.yuv" << std::endl;
        return;
    }
    
    size_t ySize = data->GetStreamWidth() * data->GetStreamHeight();
    size_t uvSize = ySize / 4;
    
    outputFile.write(data->GetYBuffer(), ySize);
    outputFile.write(data->GetUBuffer(), uvSize);
    outputFile.write(data->GetVBuffer(), uvSize);
    
    outputFile.close();
}
```

YUV420, also called I420, splits an image into Y (brightness) at full resolution and two color planes, U and V. Suppose `GetStreamWidth()` returns 1920 and `GetStreamHeight()` returns 1080.

1. The Y plane holds width × height bytes, so `ySize` is 2,073,600.
2. U and V are each a quarter of Y, so `uvSize` is 518,400.
3. The function writes Y first, then U, then V, taking the pointers from `GetYBuffer()`, `GetUBuffer()` and `GetVBuffer()`.
4. The file gains 3,110,400 bytes for this frame.

The stream is opened in binary append mode, so each frame is added after the previous one in `output.yuv`.

A `YUVRawDataI420` frame also carries a rotation, available from `GetRotation()` as 0, 90, 180 or 270 degrees. In the guide's example that value appears in the frame callback's log line, while `SaveToRawYUVFile` writes only the three planes.